"Not eligible" is the HIPAA status of Claude Managed Agents, a beta product available on the Claude API and Claude Platform on AWS. The status extends to all Managed Agents sub-features. Webhooks, which notify an endpoint of major state changes so that an application does not have to poll, are among those sub-features and are therefore not HIPAA eligible.